**What a null attestation comment means**

A null `comment` on an attestation in the Claude Compliance API's security posture response is ambiguous until you know whether comments were read at all. One top-level field settles that. If it says `available`, null means there is no comment, or the attestation was saved only moments earlier. If it says `not_enabled`, comments are not returned for this organization, so all of them are null. It can also say `not_permitted`, `requires_organization_key` or `unavailable`, and new values may appear, which clients should treat as `unavailable`. The field is `comments_status`.